Devon runs a small shop of bicycle accessories on Amazon. He is tired of tips that could apply to any store, and he is wary of a tool that might change his listings while he isn't looking.

The Amazon Selling Partner plugin, a beta plugin on the Claude marketplace that links an Amazon Seller Central account to Claude, speaks to both concerns. According to its listing, a seller can ask Claude about three areas: sales, inventory and listing performance. The recommendations that come back are, in the listing's words, "grounded in your own data, not generic advice."

The listing also says that the seller reviews and approves every action, and does so without switching back to Seller Central. Devon could ask how his bike lights are performing, read a recommendation drawn from his own numbers, and decide for himself whether a proposed action goes ahead.